# Questions operators ask about what a Claude Code self-hosted runner controls

Self-hosted environments, in public beta on Team and Enterprise plans, run Claude Code cloud sessions on runners inside an organization's network. Some controls come from the runner, and others are left to the operator.

**Does Claude Code block sessions from reaching unknown hosts?**
No. It can neither enforce default-deny egress (blocking all outbound traffic except to allowed hosts) nor confirm that such a policy is in place. The operator applies it at their own network boundary on every environment. Session code is directed by the model and can attempt a connection to any host, and the network-layer policy bounds where such an attempt can land.

**Can the policy be skipped if auto mode is off?**
It is needed in every permission mode. The default pre-approved tool set contains `Bash`, so outbound connections from the shell happen with no permission prompt whether or not auto mode is in use.

**What does the runner do to a session's proxy variables?**
When `--proxy-authorization-command` or `--proxy-authorization-file` is set (Claude Code v2.1.238 or later), sessions reach the egress proxy solely through a local listener that the runner operates. To arrange that, the runner strips `ALL_PROXY` from each session's environment, deletes whichever spellings of `HTTPS_PROXY` and `HTTP_PROXY` you left unset, and fixes `NO_PROXY` at the value the runner itself has.

**Who sets git identity and credentials?**
By default the operator does, while the runner handles only the repository checkouts. There are two approaches. Starting the runner with `--configure-git` makes it write the identity and commit-signing config used by Anthropic-hosted sessions. Shipping git config in the image lets you define identity and push credentials yourself, for example to commit as your own bot.